# Questions before launching an automated Managed Agents job

These questions come up when a service generates Claude Managed Agents configurations and starts sessions without a person checking each request. An agent is the stored configuration made with `agents.create()`, a session is one stateful interaction with it, and `initial_events` is the list of events sent when the session is created.

**How many third-party connections can one agent define?**
The `mcp_servers` array allows 20. Each entry is an MCP server connection for a standardized capability such as GitHub or Asana, and the names must be unique.

**Is there a ceiling on skills?**
An agent's `skills` array holds at most 500. A skill is customized "best-practices" context that is disclosed progressively.

**Can an outcome-driven run begin with one request?**
Yes. Include one `user.define_outcome` event with its `rubric` in `initial_events`, and the separate send after creation is no longer needed.

**Can the job approve a tool call in advance by seeding a confirmation?**
No. At creation the agent has not taken a turn, so `user.tool_confirmation`, `user.tool_result` and `user.custom_tool_result` are all rejected. A seeded `user.interrupt` fails as well, because nothing is running for it to stop.

**If one seeded event is invalid, do the rest still go through?**
They do not. Validation of `initial_events` is all-or-nothing: a single failure rejects the full request and leaves no session behind. The job has to fix the list and submit the create request again.